**Q: A colleague sent me an NCT number and nothing else. With the ClinicalTrials.gov connector, how much can Claude tell me about that study?**

Quite a lot. The connector's `get_trial_details` tool takes a trial's NCT identifier and retrieves comprehensive protocol information for that specific trial. Claude gets back:

- the full eligibility criteria, both inclusion and exclusion
- the detailed study design and methodology
- primary and secondary endpoints, with their measurement timeframes
- all study locations, with contact information
- sponsor details and enrollment targets
- links to published results

Give Claude the NCT number and ask for the parts you need, such as the exclusion criteria and the site contacts.